**Q: What should I log during the `drop_block` eval run on our unfixed harness? Just the overall score?**

An overall score hides the comparison you need. That run is Arm 2 of the three-arm protocol for preserved thinking, the Claude API check on models such as Claude Opus 5.5 that invalidates replayed `thinking` blocks after an earlier turn is edited. Record `input_transformations`, whose entries identify the dropped blocks, for every response. Then join those records to each conversation's eval score and token usage.

With the join you can split conversations into those that lost reasoning and those that kept it, and see whether the first group scored worse or used more tokens, and by how much. Set `drop_block` only in the eval runner's configuration, never in production code.